A ticket titled "request new credentials for transcripts" sits in the backlog at a ski-resort operator on Claude Enterprise. The developer's export job already downloads chat messages, and the next milestone adds longer agent work, some done on laptops and some in the cloud.

The ticket can be closed without action. The job's Compliance Access Key, the key created in claude.ai for Compliance API calls, already carries `read:compliance_user_data`, and that same key and scope unlock both families of session endpoints:

- The **local session endpoints** return sessions that users run on their machines or in Claude add-ins while signed in with their Claude Enterprise account.
- The **remote session endpoints** return sessions in the cloud, such as cloud Cowork sessions.

Neither family reaches beyond Claude Enterprise content.